**`NPM_TOKEN` in the MCP Registry publishing workflow**

`NPM_TOKEN` is a GitHub Actions secret holding your npm token, needed by the npm example workflow that publishes a server to the MCP Registry (in preview). It is separate from any registry credential. The workflow hands it to `npm publish` through the `NODE_AUTH_TOKEN` environment variable. Servers packaged elsewhere may likewise need secrets for their own package registry.

```yaml
- name: Publish package to npm
  run: npm publish
  env:
    NODE_AUTH_TOKEN: ${{ secrets.NPM_TOKEN }}
```